**There's an `approve()` method somewhere, isn't there?**

*Claude Managed Agents, Python SDK. A call is waiting on approval and I've been hunting for an approval endpoint.*

The approval is an event that you send into the session. Call `sessions.events.send` (on the SDK's `beta.sessions` namespace) with a `user.tool_confirmation` event whose `result` is `"allow"` or `"deny"`:

```python
sessions = AsyncAnthropic().beta.sessions

await sessions.events.send(
    session.id,
    events=[{
        "type": "user.tool_confirmation",
        "tool_use_id": call.id,
        "result": "deny",
    }],
)
```

`call.id` is the ID of the tool-use event that paused. When nobody is watching the run, answer `deny`, and never answer `allow` to every paused call. A script that can use an API key, a Claude API access token or a self-hosted worker's cloud credentials can approve its own call this way, so keep those credentials out of its reach.